**A check before running commands as the proxy account**

Setting up Claude Code's self-hosted Agent Proxy, in public beta, involves running commands as its dedicated account through `sudo -u agent-proxy`, such as installing that account's Claude Code. One check on the VM comes ahead of the first such command. The output of `sudo -l` should include `use_pty`; when it doesn't, use `visudo` to add `Defaults use_pty`, and only then continue.